A user who belongs to no role-based Identity Provider (IdP) group is not provisioned an account in Claude or Claude Console once roles come from groups, while membership in a seat-tier group can be skipped. To link a role with its group, the admin clicks "Add" beside the role and chooses the IdP group in the dropdown. These controls are in User provisioning, and they are used after toggling on Enable group mappings.